**Worked example: a blog post from headline to closing action**

This example applies the content-creation skill of Anthropic's marketing plugin to a hypothetical blog post about customer churn.

*Keywords.* The skill asks for one primary keyword and 2-3 secondary ones. The writer picks "customer churn" as primary and plans it for the headline, first paragraph, one subheading, meta description and URL slug. Secondary terms go into body copy and subheadings where they read naturally, without keyword-stuffing, since human readers come first.

*Headline.* Seven templates are available:

- "How to [achieve result] [without common obstacle]"
- "[Number] [adjective] ways to [achieve result]"
- "Why [common belief] is wrong (and what to do instead)"
- "The [adjective] guide to [topic]"
- "[Do this], not [that]"
- "What [impressive result] taught us about [topic]"
- "[topic]: what [audience] needs to know in [year]"

The writer takes the numbered template, whose sample in the skill is "7 Proven Ways to Reduce Customer Churn". That headline already contains the primary keyword.

*Hook.* A hook is the opening line. The skill offers six formulas, each with a sample sentence: surprising statistic, contrarian statement, question, scenario, bold claim and story opening. The writer chooses a story opening, modelled on the sample "Last quarter, our team was spending 20 hours a week on reporting. Here is what we did about it."

*Call to action.* For a blog post, the skill puts the call to action (CTA) at the end, after the reader's trust has been earned. Had the piece been a landing page, the CTA would sit above the fold so that users need not scroll to act. In an email it would come after value is established, not in the first sentence.